One pull request in a payments refactor is large enough that the tech lead wants a full account of it on the team's status page: what changed, how it was checked and which commits went in.

The project-artifact skill, from the Claude Code plugin of that name in anthropics/claude-plugins-official, calls this a per-PR write-up and names two commands for gathering its material:

```bash
gh pr view <n> --json body
git log --oneline <base>..<branch>
```

The first returns the body of PR number `<n>`, and the skill tells Claude to use it for the narrative of what landed and how it was verified. The second lists the commits between the base and the PR's branch, and it is run only if the write-up will show a commit table. If the tech lead wants only the narrative, the PR body is enough.